**Missing conversation after resuming a `claude -p` session**

Running out of disk space or quota during a non-interactive Claude Code run with `claude -p` can leave some of the run's data unwritten. If the session transcript is only partly stored, resuming that session later may show gaps in the conversation. Claude Code warns about the loss once the run ends, with a line on stderr containing `Claude Code could not save` and the reason, such as `the disk is full (ENOSPC)`.